**Does anything screen the RFQ for leaked internal numbers in the Claude for Manufacturing supplier-quote-request skill?**

Yes, the outbound document check does. After emitting the sendable RFQ block, the text a supplier would receive, the skill reads that block alone and rejects it if it holds any of these:

- a unit price, PO number or total from purchase-order history
- any other supplier's name
- a target price
- any rate value from an `MFG_*` variable or the plant profile

The check is defined under *The outbound document check* in the plugin's `shared/secret-config.md`. Supplier cover emails go through the outbound check too, and so do chase and restatement drafts.